**Why would sample Ruby code skip `:memory_store` when looping over a Claude Managed Agents session's resources? And why the colon?**

A session's resource list can include memory store entries, and those entries have no `id`. Code that prints an ID for each attached resource therefore leaves them out:

```ruby
client.beta.sessions.resources.list(session.id).data.each { |entry| puts "#{entry.id} #{entry.type}" unless entry.type == :memory_store }
```

The colon is there because the Ruby SDK gives `entry.type` as a Symbol, so the comparison is against `:memory_store` rather than the string `"memory_store"`. Ruby evaluates the trailing `unless` before the `puts`, which means `entry.id` is never read for a memory store. The entries themselves are in the `data` array of the object that `list` returns.